TTL, short for time-to-live, is the lifetime setting of a Claude API prompt cache entry. Its default is 5 minutes. That value applies when `cache_control` is written as `{ type: "ephemeral" }` with no `ttl` field, as in this system prompt block for the TypeScript SDK's `client.messages.create`:

```typescript
system: [
  {
    type: "text",
    text: "You are an expert on this large document...",
    cache_control: { type: "ephemeral" }, // default TTL is 5 minutes
  },
],
```